An after-school tutor is preparing a session for a sixth grader who mixes up halves, thirds and sixths. He knows what he wants to show and can say it in a sentence. He wants to know whether a sentence is enough, and how many pictures he can expect back.

With Coteach, a plugin in the Claude marketplace for K-12 math educators, the input is a plain-language description. The user describes the visual that is needed, and Coteach generates up to four separate math diagrams directly in Claude. The tutor could write, for example, that he needs fraction models showing one half, one third and one sixth. The number four is a ceiling: Coteach generates up to four diagrams, so he should plan for that many at most from his description, each one a separate diagram.